The trade-study-report skill in Claude for Manufacturing has a quick-start sequence that begins by loading the matrix of criteria, weights, options and scores, then checking that weights sum to 100 and that every option is scored. Next it computes weighted totals and ranks the options, runs the sensitivity analysis, and checks constraint compliance separately. It finishes by writing the memo, covering the recommendation, reasoning, what was ruled out and the risks, and producing a reviewable scored comparison table.